Evaluating an agent that generates slides is the topic of one session at Code w/ Claude 2026. According to that session's description, an eval (evaluation) system was built from real user projects, driven by rubrics and able to be replayed. The session's full title is "Evals for taste: Hill-climbing a slide-generation agent".